Research questions frequently stay open when the data they need sits in separate places, because manual joining takes so long. AI offers a way through: it can bring unlike data types into agreement, cope with very large volumes, and use material that is messy, unorganized or qualitative. This argument appears in lesson 34 of AI Fluency for Scientists (beta), the Claude Academy course for life scientists.